# Office Hours: Permissions That Change Mid-Session

*Two engineers discuss an agent on Claude Fable 5.2 that uses the Claude API's tool search tool. The model has preserved thinking, which checks replayed `thinking` blocks against the `system` prompt, `tools` and earlier messages.*

**Junior:** Users can grant deploy permission partway through. I planned to list the deploy tool from the start with `defer_loading: true`.

**Senior:** Not with tool search in the request. Search can find a deferred tool and call it, so the tool stays out of `tools` until the permission exists.

**Junior:** Then I add it later. Doesn't that change the tool set and break the thinking?

**Senior:** A regular tool must never be appended mid-conversation. Append this one with `defer_loading: true`. A deferred tool that nothing has referenced sits outside the compared prefix, which makes the append safe. On that same turn, announce it with a `tool_addition` block in an appended `role: "system"` message, under the beta `mid-conversation-tool-changes-2026-07-01`. MCP servers, plugins and big catalogues of rarely used tools follow the same pattern.

**Junior:** Can the announcement go anywhere?

**Senior:** It has to come after a user message, and the `tool_result` turn qualifies. Watch for a paused assistant turn that ends in a server-tool result. Directly after one, text-only system messages pass but tool changes get a 400, so resume the turn first.

**Junior:** And when the user revokes the permission?

**Senior:** The definition stays in the array. Send a `tool_removal` block in another appended system message, under the same beta. If a call to the deploy tool still comes back, your harness returns an ordinary "not available" error.